# Worked example: finding the minimum Ruby SDK version for a research assistant

A team is building a research assistant on Claude with the Anthropic Ruby SDK and wants the earliest release that included everything on its list. The method is to find the version that added each feature and take the highest.

**Step 1: tools.** The assistant edits text with `text_editor_20250728`, added in 1.4.0 (2025-08-05); the older `text_editor_20250429` dated from 1.2.0 (2025-07-18). It runs code with the code-execution-2025-08-26 tool, which came with input schemas in 1.8.0 (2025-09-02), and fetches pages with `web_fetch_20250910`, from 1.9.0 (2025-09-10). The running floor is 1.9.0.

**Step 2: content.** Search result content blocks appeared in the notes for both 1.2.0 and 1.5.0 (2025-08-08). Documents in tool results arrived in 1.9.0, and the `context-1m-2025-08-07` beta in 1.6.0 (2025-08-12). The floor stays at 1.9.0.

**Step 3: skills and tool running.** Agent Skills support came in 1.12.0 (2025-10-16) and the run-tools implementation in 1.14.0 (2025-11-07), lifting the floor to 1.14.0.

**Step 4: structured results.** Version 1.15.0 (2025-11-14) supported structured outputs only as a beta. The team plans to send its message format in `output_config`, and that migration away from `output_format` happened in 1.17.0 (2026-01-29), which also added Structured Outputs in the Messages API.

**Answer:** 1.17.0.

**Variation:** if the team also adopts Claude Managed Agents, the answer becomes 1.31.0 (2026-04-08), the release that first added it to the Ruby SDK.